**Q: I've collected a pile of handy prompts over the months, on all sorts of topics. Should I put every one of them on my MCP server?**

Include only those that meet three standards. Prompts on a Model Context Protocol (MCP) server should be high-quality, well-tested, and relevant to that server's purpose. An MCP prompt is a reusable set of user and assistant messages that clients invoke, and it works as a pre-built workflow combining the server's own tools and resources. A prompt on an unrelated topic fails the relevance standard, and an untried draft fails the testing one. The "format" prompt in Claude Academy's course on Claude with Google Cloud's Vertex AI shows the kind of focus to aim for: it does one defined task, rewriting a chosen document in Markdown.